**Partial output ends a wait too**

A build reports that its first stage is done while later stages continue. The application, using async tools on the Claude Messages API, sends this as a late result that still has `status: "running"` and answers the pending `wait` call in the same message. The answer needs text that lets Claude know why the wait is over. Anthropic's recommendation doesn't distinguish this progress update from a final outcome: both get `A result arrived.` as the `content`. The API performs no validation of that string.